**Lecture notes: what carries over between code execution requests**

The Claude API's code execution tool runs Claude's commands in a container, a sandbox with its own files. Three questions determine what a later request can still see.

**1. Is it the same container?** Any response in which Claude ran code has a top-level `container` object holding an `id`. Files created in one request are available in the next only if that ID is sent in the next request's top-level `container` parameter. Containers are fully isolated from one another and from the host system, so a new container has no route to an old one's files. File access inside a container stops at the workspace directory, and the container is scoped to the request's workspace, as the Files API is.

**2. Which kind of state is needed?** Reuse preserves files. Python interpreter state, such as a variable defined earlier, is preserved under two further conditions that must both hold: the tool type is `code_execution_20260120` or later, and programmatic tool calling (calling tools from within the sandbox) is in use. Claude Haiku 4.5 is the exception. It accepts the newer tool types, but programmatic tool calling and REPL state persistence aren't available on it, so those versions behave like `code_execution_20250825`.

**3. How old is the container?** Idleness does not end it. About 5 minutes without activity leads to a checkpoint, and a request with the container's ID restores it. Age does end it: 30 days after creation the container expires and can no longer be reused. The `expires_at` timestamp beside the ID is a shorter rolling value, so it cannot be used to read off the 30-day date.